A `chan_` ID is assigned to the project created when a classic project is upgraded to the new projects experience. The upgrade archives the classic project, and the chats stay there. In the Claude Enterprise Analytics API, the upgraded project can then appear under one ID on `/v1/organizations/analytics/apps/chat/projects` and under another on `/v1/organizations/analytics/projects`. No field links the two IDs.